**A planned redesign of MCP tool output**

Return types from Model Context Protocol (MCP) tool calls differ in fidelity, and the maintainers want structured and unstructured output to be simpler to handle. Their proposed answer is to rework the `tools/call` interface itself. That job would go to the Core Primitives Working Group, a group being set up in the current roadmap period. In the roadmap of 2026-11-16 the item is named "tool result shape," and it describes intended work with no guarantee of timing or final form.